Halfway through a configuration change, a platform engineer realizes that she pointed Claude at the wrong environment. Her first instinct is to abandon the Slack thread and explain everything again from scratch. She also wants her teammates to see the edit before it lands.

Claude Tag lets her redirect without starting over. She replies in the same thread:

```text
Change of plan: target the staging config instead, and post the diff here before applying anything.
```

When she redirects inside the thread, Claude keeps everything the session has already learned, so its earlier investigation carries over to the new target. The second half of the message matters too. A diff shows the lines that would change, and asking for it first means that she and the rest of the channel can review the change before Claude applies it.